**`network.deniedResolvedAddresses` in srt: separate IPv4 and IPv6 entries**

`network.deniedResolvedAddresses` is the Anthropic Sandbox Runtime (srt) setting for addresses and ranges that allowed hostnames must not resolve to, and its IPv4 and IPv6 ranges should be listed separately. An IPv6 range wide enough to cover the IPv4-mapped block `::ffff:0:0/96`, such as `::/0`, matches IPv4 answers on some runtimes but not on others. It should not be relied on to deny IPv4.